A QA tester at a game studio spends his days turning vague complaints like "it sometimes fails" into exact steps that trigger the failure. He would like to use that skill for the Model Context Protocol (MCP), though he doesn't want to write patches or edit the specification text.

The MCP project names reproducing reported bugs as one of its ways to contribute, and it requires no change of his own. He takes a bug that someone has already reported and tries to make it happen again.

Where he looks depends on what the bug concerns. Issues about the specification or the docs are at https://github.com/modelcontextprotocol/modelcontextprotocol/issues. Each SDK and tool has its own repository in the `modelcontextprotocol` GitHub organization, and its bugs are filed there. Being active on issues is also one of the paths to organization membership.